Three merges in a row were blocked at a food-delivery startup by tests that failed once and passed on retry. Samir wants many eyes on the dispatch service's repository at once instead of reading each test file himself.

Anthropic's orchestration mode example for the Claude API fits this job. The Python script has `claude-opus-5-6` divide a substantive request among parallel subagents and combine their reports. The agents work in whichever directory the script is started from, so Samir changes into the repository root first and runs:

```bash
python orchestration_mode.py "Review this repository for flaky tests and propose fixes."
```

The launch location matters for safety too. The example's bash tool executes model-written commands on Samir's machine with no sandbox, and several agents do so in parallel. He should pick a directory and environment he is comfortable exposing before he presses Enter.